Allowing `aws-external-anthropic:*` on a single workspace ARN looks like full access, yet on Claude Platform on AWS the ARN constraint silently filters out account-scoped actions. Creating a workspace and enumerating workspaces are two such operations. Their IAM actions, `aws-external-anthropic:CreateWorkspace` and `aws-external-anthropic:ListWorkspaces`, take effect only when allowed with the wildcard resource:

```json
{
  "Effect": "Allow",
  "Action": [
    "aws-external-anthropic:CreateWorkspace",
    "aws-external-anthropic:ListWorkspaces"
  ],
  "Resource": "*"
}
```